# Design note: when "allow" is not the last word in Claude Code

An allow rule, or a hook that answers "allow", normally lets a tool call proceed without a prompt. Claude Code 2.1.323 (November 12, 2026) added cases where that answer is limited, set aside or not remembered.

**Saving a rule.** Choosing "don't ask again" creates an allow rule. Two kinds of rule were made temporary: one that looks like it holds a secret, and one that would be saved to a `settings.local.json` that git tracks. Such a rule lasts for the session and is not saved.

**Failed checks around hooks.** Two situations were redefined.

- A `PreToolUse` hook returned "allow", and the tool's permission check then failed with an error. Claude Code was changed to decide the call as though no hook had answered.
- A `PermissionRequest` hook rewrote the input, and the permission check failed on the rewritten input. Claude Code was changed to ask again, or to refuse the call where nobody can answer.

**Artifact updates.** An update began asking first, even under an allow rule, when people outside the user's organization can see the artifact. The prompt also appears when Claude cannot check who can see it.

**Security review and skills.** Outside auto mode and bypass, `/security-review` was changed to ask before Claude runs it. Under the same condition, git commands written inline in skills stop in bare-repository worktrees and similar folders until the user allows them.